**Q: If a release channel gets moved back to an older version, will my native install of Claude Code downgrade along with it?**

Not if the older release comes before 2.1.353. Claude Code 2.1.353 (December 18, 2026) changed native installs so that, from January 6, 2027, they stay on their current version when a release channel moves back to a release before 2.1.353. The start date is January 6, 2027, later than the release date itself.

You can still get such an older release on purpose by naming it:

```
claude install <version>
```

That command still installs a release from before 2.1.353, even though the channel's move back doesn't take your native install there.